The `vertex` module of the Anthropic Rust SDK (beta) serves Claude Models on Google Cloud (Google managed), and its Cargo feature is also called `vertex`. With that feature on, a client is built like this:

```rust
use anthropic::platforms::vertex;

let client = vertex::ClientBuilder::from_env()
    .region("global")
    .project("my-project")
    .build()?;
```

It is one of two Google Cloud clients. The other offering, Claude Models on Google Cloud (Anthropic managed), has its own: the feature is `google-cloud`, spelled with a hyphen, and the module is `google_cloud`, spelled with an underscore.